A recipe and meal planning service streams Claude's answers through a company proxy to a mobile app. Simple questions work. Requests for a month of menus on a budget often die before the first word, because the app gives up when it has seen no characters for a set time.

The connection is alive during that wait. While Claude is thinking, the Claude API holds the stream open by sending events that contain no text. One example is a `thinking_delta` event, the type that delivers thinking text, whose string is empty. The app's timer counts only visible text, so it ignores these signs of life. There are two fixes. The client or proxy can restart its timer whenever any event arrives, empty or not, or it can use a longer timeout. The developer should check both the app and the proxy, since either can be the one that times out.